ZDR, short for zero data retention, has one point of overlap with Claude Managed Agents (beta): self-hosted Managed Agents under Legacy ZDR. Apart from that exception, Managed Agents is listed as not eligible. A Managed Agents session is a stateful resource, and the transcript it produces persists until you delete it.